"Make the homepage faster" was the whole instruction a marketing site's lead engineer gave his coding agent. He can't tell how long it should keep working, or whether it will quit before the page is good enough.

The Claude Code article "Loop engineering: Getting started with loops" recommends clear success and stop criteria as a way to keep a loop's token usage bounded. A loop here means an agent repeating cycles of work until a stop condition is met. The advice is to be specific about what done looks like, so Claude can arrive at the solution sooner, "but not too soon." In Claude Code, the `/goal` command lets him state both a target and a cap:

```
/goal get the homepage Lighthouse score to 90 or above, stop after 5 tries.
```

The score of 90 defines success, and the five tries limit the spending.